**I'm new to Ruby and just started a project that should talk to Claude. How do I get Anthropic's library into it?**

Add the Anthropic SDK for Ruby to your application's Gemfile, the file in which a Ruby project lists the gems (packages) that it depends on. The line names the `anthropic` gem and a version constraint:

```ruby
gem "anthropic", "~> 2.25.0"
```

Here `"anthropic"` is the gem name and `"~> 2.25.0"` is the version requirement. Check your interpreter as well, because the SDK works only with Ruby 3.2.0 or later. After the gem is part of the project, your code loads it with `require "anthropic"` and can call the Claude API.